The quality clause list is attached to a supplier request for quote in Step 4 of the `supplier-quote-request` skill, part of Anthropic's Claude for Manufacturing plugin. It covers certifications, material certs, first article inspection, PPAP (production part approval process) submission level, certificate of conformance, right of access, change notification, retention and lot traceability. The list goes in at its current revision, since the skill holds that "Revision matters as much here as on the drawing." Where clauses vary by customer program on the same part, the skill surfaces the variation and never merges the sets.